**Getting your own value back without changing the team's Claude Code setup**

Your team's committed `.claude/settings.json` turns spinner tips on, and you want them off without altering what colleagues see. Editing the shared file would affect everyone, and your user file ranks too low to win. The level that fits sits just above shared project settings and covers only you in that project. Put `"spinnerTipsEnabled": false` into `.claude/settings.local.json`, Claude Code's project local settings file.